To keep users to an approved list of cost codes in Claude Enterprise, an Owner selects "Predefined values only" under Allowed values when creating a project tag. The codes can be typed one per line or supplied in a CSV file with a single column headed `value`:

```csv
value
CC-1042
```

New codes don't require a new tag, since the tag's entry on the Tags page offers "Add values" and "Import CSV." An Owner who wants users to type their own codes selects the other option, "Any value."